A developer advocate is preparing a meetup talk about what the Model Context Protocol (MCP) community cares about. He has heard that contributors are working through the project's principles together, and he has been piecing a slide together from remarks people made in chat. He wants to know who owns that work and where it will be published.

The owner is the MCP Governance Working Group, which stewards MCP's stated community values. Its scope includes the values workshop, which its charter describes as in progress. The group is to land that workshop as a public artefact under `docs/community/`, the same location that holds the governance content it stewards. For his talk, he can say that the workshop is in progress and name `docs/community/` as its planned home. To voice a concern about the community's values, he can use `#governance-wg` or the monthly working session.